Firing a kiln costs hours and fuel, so the developer of a pottery studio's assistant wants three behaviours: cleared requests start without pestering the studio owner, refused ones never start, and anything odd halts the program.

That matches how the Claude Managed Agents reference custom tool loop for Python (beta namespace, Python 3.11+, `anthropic` 2.19.0+) picks a step. A call's state is a processed confirmation or closure recorded in `states`, falling back to the event's `evaluated_permission`. A custom tool call (the developer's own function) that is already `allow` runs unprompted, `ask` prompts, and `deny` or `closed` is skipped.

```python
def next_step(call):
    state = states.get(call.id, call.evaluated_permission)
    if state == "ask":
        return confirm
    if call.type != "agent.custom_tool_use" or state in ("deny", "closed"):
        return None
    if state == "allow":
        return run
    raise RuntimeError(f"Not running {call.id}: its permission is {state}")
```

Any other value on a custom tool call reaches the `RuntimeError`, and the kiln stays cold.